**No dynamic filtering on Vertex AI, no web tools on Bedrock**

Dynamic filtering of search results, tied to the `_20260209` version, is missing on Vertex AI, where Claude can use only `web_search_20250305` and has no web fetch. Amazon Bedrock offers neither server tool. On Microsoft Foundry both tools are GA (generally available), though a Hosted on Azure deployment is held to the basic versions, `web_search_20250305` and `web_fetch_20250910`. The Claude API and Claude Platform on AWS provide both web search and web fetch as GA tools.